Priya, an engineering director, is preparing a budget slide, and a colleague sends her a tidy report showing a "17% improvement in commit velocity" and a weekly cost of $103.45. She wants to know whether she can quote those numbers as evidence.

She should not. The document is `sample-report-output.md` in Anthropic's GitHub repository `anthropics/claude-code-monitoring-guide`, titled "Claude Code Productivity Report". A note at the top says: "This is a sample report generated by Claude Code using the Linear MCP integration and telemetry metrics." Its figures and its tickets, such as KAS-10 through KAS-15, are sample data rather than real results. The file shows what a report looks like when Claude Code usage metrics are combined with issue data from Linear. For a number she can put on a slide, Priya needs a report built from her own team's data.